Claude for Google Workspace gives Claude three abilities in Google Docs, Sheets, and Slides. Claude can read the file that is open, it can see what the user has selected, and it can make changes directly in that file. Anthropic described these abilities on October 6, 2026, when it announced that the add-on was in public beta on all paid plans.